To stop Claude from writing and running code that filters fetched web content, one property on the web fetch tool is enough. The behavior being stopped is dynamic filtering, used by `web_fetch_20260209` and later versions. The value to supply is an array holding the single string `"direct"`, and it goes inside the tool's own entry in the Messages API `tools` list. The property's name is `allowed_callers`:

```json
{
  "type": "web_fetch_20260318",
  "name": "web_fetch",
  "max_uses": 5,
  "allowed_callers": ["direct"]
}
```